# Reference: the deep-memory templates of the memory-management skill

Deep memory is the `memory/` directory used by the memory-management skill in Anthropic's productivity plugin, found in the GitHub repository anthropics/knowledge-work-plugins. The directory contains one glossary file and three folders, and the skill supplies a template for each kind of file.

**`memory/glossary.md`** is the full "decoder ring" for workplace language. Its template has four tables. Acronyms has columns for term, meaning and context. Internal Terms pairs phrases such as "ship it" with their meanings. Nicknames → Full Names maps short names to people, and Project Codenames maps codenames to projects.

**`memory/people/{name}.md`** is a complete profile of one person. It opens with four fields, shown here with the skill's invented example:

```markdown
# Todd Martinez

**Also known as:** Todd, T
**Role:** Finance Lead
**Team:** Finance
**Reports to:** CFO (Michael Chen)
```

Three sections follow these fields: Communication, Context and Notes.

**`memory/projects/{name}.md`** holds the details of one project. Its opening fields record the codename, other names and status:

```markdown
# Project Phoenix

**Codename:** Phoenix
**Also called:** "the migration"
**Status:** Active, launching Q2
```

The sections after them are What It Is, Key People and Context.

**`memory/context/company.md`** belongs to the `context/` folder, which covers the company, its teams and its tools. The template has three tables. Tools & Systems lists each tool, its use and its internal name, as when Salesforce is called "SF" or "the CRM". Teams lists what each team does and its key people. Processes explains recurring events such as the weekly sync.